**`anthropic-workspace-id`: two ways to send it from PHP**

`anthropic-workspace-id` is the header that names a workspace when an API key isn't scoped to one workspace. The Claude API PHP SDK offers two routes. One is the `workspaceID:` argument on every `create()` call; the other is a middleware that sets the header for the whole client. A header set by middleware also reaches the tool runner and the Managed Agents methods. When both are present, the call's `workspaceID:` takes priority.

```php
$message = $client->messages->create(
    model: 'claude-opus-5-6',
    maxTokens: 1024,
    messages: [['role' => 'user', 'content' => 'Hello']],
    workspaceID: 'wrkspc_...',
);
```